**Tracking Bundle attachments when a channel is removed**

A tool that tracks which Claude Tag Bundles are attached to which Slack channels cannot rely on `ccr_agent_proxy_profile_unbound`, the Activity Feed's detach event, alone. When a channel is removed its Bundles are detached with it, and no per-Bundle event marks that. The tool should clear every attachment for the channel when it sees the removal event, `ccr_agent_deleted`. The Claude Tag API is a beta that only Claude Enterprise organizations can use.